A biotech equity analyst worries that a polishing pass on a trial forecast could quietly alter a dose or drop a reference before he sees the report. The copy-editing prompt of Anthropic's Clinical Trial Forecast skill, which estimates the probability that a registered trial meets its goal, is written against that. It gives Claude, acting as copy editor, no tools and forbids adding facts.

Claude is told to keep every number, trial name, NCT id (the trial's registry identifier), dose, timepoint, table and citation in the input, along with figure references (the `![…](figures/…)` lines and their italic captions). It must remove nothing substantive and must not change any value or parameter name. What it may cut is repetition, hedging, throat-clearing and meta-commentary, and it is required to reshape the prose.